**Message routing in a Claude Code project**

Message routing in a project conversation is decided by Claude. A quick question usually gets answered right in the conversation. New work goes either to a new thread or to a thread already working in that area, and Claude tells you which one it chose. A single message containing several unrelated tasks is split into separate threads. Threads are the parallel sessions that do a project's work. Projects are in public beta on Pro, Max, Ultra, Team, and Enterprise plans.